**Normally I wake an idle Claude Managed Agents session by posting "continue". Why doesn't that work after it hits its spend cap?**

An idle session showing `stop_reason: budget_reached` isn't waiting for input; it is held by its session budget. A `user.message`, or any other event that starts new work, gets a 400 naming the settle events that are still accepted, meaning events that resolve work already in progress. No event of any kind resumes the session, settle events included.

Update the budget instead. Either set a new cap strictly greater than the list cost consumed so far, or remove the budget with `budget: null`, knowing that a removed budget can never be re-added. After either update the paused work resumes automatically, with no follow-up message needed.